Wei, a hospital scheduling coordinator, asks Claude about next week's meetings and gets an error with AADSTS50076. His colleague Ana gets a similar failure with AADSTS50158.

Both codes come from Microsoft Entra Conditional Access policies acting on Claude's Microsoft 365 connector, and they mean different things.

AADSTS50076 means a policy required multi-factor authentication on a server-side request, one that Claude's servers make on the member's behalf. Wei can clear it by disconnecting and reconnecting Microsoft 365 in Customize > Connectors. If it keeps happening, the Microsoft 365 connector security guide is the place to look.

AADSTS50158 means a policy required an external security check, such as a third-party MFA provider or terms of use. Ana's administrator can open the failed entry in the Entra sign-in logs, where the Conditional Access tab can show which policy required it.